To limit Claude access to one application, the developer of a school timetable assistant on Azure added a condition requiring the token's `azp` value to equal his identity's client ID. The ID is correct, but every exchange since then has been refused.

The condition lives in an Anthropic federation rule, the part of Workload Identity Federation that matches claims in a Microsoft Entra token. A rule that matches on a claim absent from the token never passes, however correct the expected value is.

Claim names depend on the token version. A v1.0 Entra token holds the client ID in `appid` and not in `azp`, while a v2.0 token carries `azp`. He should decode the token his workload receives and read `ver`. If it shows `1.0`, that explains why the `azp` condition fails, and the rule has to match only claims that the decoded token contains.